**Q: I'm new to the Claude platform's beta Compliance API. What states can a review case be in, and is there anything that tells me why one ended?**

A review case has two possible states. Its status has the type `BetaComplianceReviewCaseStatus`, which is a union of `BetaComplianceReviewCaseOpen` and `BetaComplianceReviewCaseClosed`, so a case is either open or closed.

For the second part of your question, the API defines a separate object, `BetaComplianceReviewCaseCloseReason`, which says why a review case closed. Sending your conclusion to the Respond to Review Case endpoint closes a case, and once a case is closed it can't be reopened.